**Every industry has messy data. Why does Claude for Manufacturing claim missing and stale data bite harder in a plant?**

The plugin's shared guidance file, `absent-is-not-zero.md`, gives two reasons. First, a plant has no single database. It runs five to eight systems that different departments bought at different times, and one physical thing carries a different identifier in each. Joins between those systems fail constantly, and a failed join looks like an absence.

Second, most of the data arrives as a file on a schedule. Scheduled exports can stop running silently, with no error raised. The folder simply stops getting newer files, while every number downstream continues to be reported as if it were today's.